The Kai case study on claude.com, which covers a cybersecurity startup's use of Claude, opens with the claim that AI has made attackers fast. It says the window between a vulnerability's discovery and its exploitation has shrunk from weeks to hours, and sometimes minutes. Because AI-enabled attackers move faster than human defenders can resolve their backlog, the case study describes an exploitable time gap that is structurally impossible to close with human-led workflows alone.